# Expired sign-in or blocked host stops Code Mode

An Enterprise Admin Console sign-in that has ended and a network that blocks `api.anthropic.com` are two things to check when Claude Code's experimental Code Mode (JavaScript-driven tool calls) is unavailable over organization policy. Try a plain restart first. For the ended sign-in, run `claude auth login` and pick your organization. For the blocked host, if the message keeps returning, have your administrator allow it. The message is `couldn't read your organization's settings or policy`.